On a past deal, a treasury director learned late that a counterparty's approval also required a parent guaranty, because the tracker had shortened the entry to one line. The closing-checklist skill in the corporate-legal plugin of Anthropic's claude-for-legal repository tells Claude to preserve every field an upstream skill populated. Its example, "Dunmore consent required, with replacement guaranty condition and 30-day notice", should appear with all three elements (consent, guarantor, notice) and not collapse to "Dunmore consent to change of control." Duplicates are detected on counterparty plus action type rather than on the freeform item name, so a Dunmore consent and a Dunmore release stay separate items. When two handoffs do match, fields are merged instead of overwritten: if one populated `guarantor` and a later one populated `notice_deadline`, the checklist row carries both.